**Submitting warm-ups for many system prompts at once**

A team with twenty different system prompts may be tempted to bundle twenty zero-output warm-up requests into one batch job on the Claude API. An entry created during batch processing would probably be gone from the prompt cache by the time the real request arrives, and the benefit that pre-warming targets, a shorter time-to-first-token, has no meaning for batch work. The platform accordingly refuses the attempt: `max_tokens: 0` is rejected inside a Message Batches request. Such warm-ups are sent as ordinary Messages API calls.